**Troubleshooting Claude Code sign-in and credential settings**

**The `/login` Cloud gateway screen says to contact IT.** Claude Code has no `forceLoginGatewayUrl`, the setting that holds the address of the organization's cloud gateway. The screen has no field for entering a URL. Once the key is set, the screen shows the address and connects on Enter.

**The sign-in screen reports a bad gateway URL.** The value must be a full URL with its scheme, as in `{"forceLoginGatewayUrl": "https://claude-gateway.example.com"}`. The other keys in the managed settings file remain in effect meanwhile.

**Claude Code won't start, and the message names `forceLoginOrgUUID`.** A managed source has set this organization list to an empty array, or to something that is neither a string nor an array of strings. People who sign in with an Anthropic account can't start Claude Code or finish a login, and are told to contact their administrator. If a `policyHelper` emits the wrong type, look for a failed helper run instead.

**New gateway sign-ins are refused on one machine.** Check `gatewayInternalNetworks` (v2.1.268 or later), the managed list of public IPv4 blocks used for the internal network. An invalid entry, or a value that isn't a list of strings, blocks new gateway sign-ins until fixed, and `/login` names the problem.

**One terminal waits while another refreshes Google Cloud credentials.** This is expected when processes share the same credentials and `gcpAuthRefresh` command, which renews Application Default Credentials. If they find the credentials expired together, one runs the command and the others wait. After 60 seconds with a request pending, a waiting process runs it itself. Setting `CLAUDE_CODE_DISABLE_AUTH_REFRESH_LOCK` to `1` disables the coordination.